The session `create` call in the Anthropic PHP SDK, found at `$client->beta->sessions->create()`, opens a Claude Managed Agents session against resources that already exist. `agent` is an array giving the type `'agent'` plus the agent's ID and version, and `environmentID` names the environment. The quickstart form also passes `asyncTools` and a `title`. The new session's identifier is read from `$session->id`.

```php
$session = $client->beta->sessions->create(
    agent: ['type' => 'agent', 'id' => $agent->id, 'version' => $agent->version],
    environmentID: $environment->id,
    asyncTools: ['type' => 'enabled'],
    title: 'Quickstart session',
);
echo "Session ID: {$session->id}\n";
```